Tomás is writing a nightly script that should alert him when an agent sandbox's permissions grow beyond the approved file, and he needs to know which exit codes mean trouble. The tool is `openshell-prover check`, installed with NVIDIA OpenShell and used in the claude-quickstarts OpenShell demo:

```sh
openshell-prover check sandbox.yaml --boundary boundary.yaml
```

When the policy stays inside its boundary, it prints `result: within_boundary` and exits 0. When the policy goes beyond it, it prints `result: exceeds_boundary`, exits 1, and gives a counterexample: a request the sandbox's policy allows and the boundary does not, such as `host=example.com:443` with `method=GET path=/`. It exits 3 when it cannot decide. Because an undecided result is not a pass, the demo's README says to treat anything other than 0 as drift, so Tomás should not test for 1 alone.